**Q: I'm benchmarking several Claude generations with one shared config that sets adaptive thinking. The newer models run fine, but the 4.5-era rows are all errors. Bug in my harness?**

Your harness is fine; the shared config is the problem. Claude 4.5 and earlier models that support only extended thinking don't have adaptive thinking, so the Claude API answers `thinking: {"type": "adaptive"}` with a 400 `invalid_request_error`:

```text
adaptive thinking is not supported on this model
```

Give those models the extended thinking configuration, with your token budget in place of `N`:

```text
thinking: {"type": "enabled", "budget_tokens": N}
```

Keep the setting per model and don't flip the whole benchmark to `enabled`, because Claude 4.7 and later models don't support extended thinking and return their own 400 for it.